Mei leads a small game studio's tools group. Her Claude Code agents pass notes to one another while refactoring an asset pipeline, and she wants to know whether anything inspects those notes before they arrive, including a note telling another agent to stop.

In Claude Code's auto mode, something does. Her setup is an agent team, an experimental feature where a lead session and teammate sessions collaborate, switched on with `CLAUDE_CODE_EXPERIMENTAL_AGENT_TEAMS=1`. Agents write to each other with the `SendMessage` tool. Auto mode, one of the permission modes, has a classifier that reviews those messages before Claude Code delivers them. The review extends to structured protocol messages, a shutdown request being one example. When the classifier blocks a message, the recipient never gets it.

The coverage is incomplete, because some messages skip the review. Mei should find out which ones do before she depends on it.